An advisor holding a pile of statements, exports and screenshots from a new prospect needs three things from it: a summary the prospect can read in plain English, a detailed handoff the analyst team can build the full proposal from, and a warm "what to expect" memo, offered as an email draft on approval. Producing these, after first cleaning and normalizing the account files into a consolidated view, is the job of `/prospect-intake`, a skill in Anthropic's Claude for Financial Advisors plugin.